**Decision guide: which outputs does `k12-check-for-understanding` produce on its slides path?**

Anthropic's `k12-check-for-understanding` skill, one of the agent skills included with Claude for Teachers, produces a short formative math check and a teacher guide. The file `rendering/claude-artifact.md` sets out what form the two take, and three questions settle it.

**Did Step 5 of the skill find a Slides type?** If it did, the slides instructions apply. The plan is a slide deck that the teacher projects, paired with a teacher guide made as a Claude Doc.

**Can the deck be created and written?** If either fails, Claude is told to write both `.html` files in the way `references/output.md` specifies, and to make no mention of slides.

**Is Claude Docs functionality available?** With it, Claude makes the guide a Claude Doc and follows Claude Docs' own instructions. Without it, the guide is written as the teacher `.html` file instead.

| Situation | Check | Teacher guide |
|---|---|---|
| Deck can be made, Claude Docs available | Slide deck | Claude Doc |
| Deck can be made, no Claude Docs functionality | Slide deck | Teacher `.html` file |
| Deck can't be created or written | `.html` file | `.html` file |

As a Claude Doc, the guide uses the sections of the teacher template: each item word for word as it appears on its slide, the item's answer and interpretation table, and what to look for.

Choosing slides does not change who sets the content. `references/output.md` still determines the items, their exact wording and order, what a figure's description may say, the guide's sections, and the absence of provenance. Its file names, styles and HTML templates serve the file path alone.